A job-board developer extracts the title, salary and location from postings. Her OpenAI SDK code asks for JSON by setting `response_format` to `json_object`. After she points the client at the Claude API, the extraction requests come back with a 400 error.

The cause is a limit in Claude's OpenAI SDK compatibility layer, which lets an official OpenAI SDK call Claude. There, `response_format` accepts a single form: `json_schema` with `strict: true`. Both `json_object` and `text` are rejected with a 400 error.

To fix the extractor, she writes a JSON Schema describing the title, salary and location fields, switches `response_format` to `json_schema`, supplies the schema, and sets `strict: true`. Any other part of the job board that sets `response_format` to `text` would fail the same way on the Claude API and needs that value removed.